**Q: I want to set permissions for a connector in a Claude Enterprise custom role, but nobody has set that connector up for our organization yet. Can I govern it from the role anyway?**

Not yet. Connector permissions in custom roles reach only the connectors that are already in place for the organization. That means an Owner or Primary Owner must first add the connector under Organization settings > Connectors and connect it with admin credentials. Once that's done, you can set its permissions on the role's Connectors tab. If you're preparing a move to role-based permissions, list the connectors you intend to govern and have an Owner or Primary Owner add them before you build your roles.